**`stream.getVideoCapabilities()` in the Zoom Video SDK**

`stream.getVideoCapabilities()` is the call that the HD Video Resolution guide in the partner-built Zoom plugin (Anthropic's knowledge-work-plugins repository) uses to check whether a device supports HD in the Zoom Video SDK. The call is awaited, and the guide's example reads two fields from the result, `maxResolution` and `hdSupported`, then logs each one to the console.

```javascript
// Check if device supports HD
const capabilities = await stream.getVideoCapabilities();
console.log('Max resolution:', capabilities.maxResolution);
console.log('HD supported:', capabilities.hdSupported);
```